Advertisers who want Claude's help with Amazon Ads work can find a package of 12 skills in the Claude marketplace on claude.com. The topics span ad types (Sponsored Products, Sponsored Brands and display), targeting by keyword and by ASIN (Amazon's product identifier), bids and budgets, the metrics ACoS (advertising cost of sales) and ROAS (return on ad spend), and reporting. The plugin that bundles these twelve skills is named Amazon Ads Optimizer – Automations.app, and its marketplace page carries an "Add to Claude" button.